**`betas`, `Betas`, `.addBeta()` and `.add_beta()`**

These four identifiers do the same job in different Claude client SDKs: they take beta names, the strings that identify experimental Claude API features. `betas` is the base form, seen in Python. C# and Go use `Betas`, Java uses `.addBeta()`, and Rust uses `.add_beta()`. Whatever the language, the SDK turns the names that it receives into the `anthropic-beta` HTTP header and sends that header on the developer's behalf.